**Briefing: the Keswick Drives memory entry in the Deal Desk workshop**

Anthropic's `cwc-workshops` GitHub repository contains Deal Desk, a workshop sample app built on the Claude Managed Agents API. Deal Desk is a chat-first interface over a multi-agent M&A (mergers and acquisitions) research team. A coordinator agent delegates to four research sub-agents in parallel, reads lessons from prior deals out of a memory store, and produces a graded investment thesis. The README describes the code as a workshop sample that is not maintained and does not accept contributions.

The `seed/` directory holds shared workshop assets, including memory entries. One entry, `production-ready-agent/seed/memories/keswick.md`, is a prior-deal lesson about Keswick Drives. All companies and financials in the workshop are fictitious, so Keswick Drives and its numbers are made up. The file reads in full:

```markdown
# Keswick Drives - PASSED (2025)

Variable-frequency drive OEM, $28M rev. Passed at IC.

Why: 38% revenue from one automotive customer, contract up for renewal in 11mo.
Management couldn't explain renewal probability above "we think it's fine."

Lesson: customer concentration >30% with near-term renewal = automatic HOLD
until renewal clears, regardless of multiple.
```

The note has three parts. The heading and first line give the outcome and a short description of the company. The "Why" explains that outcome with the details of this one deal. The "Lesson" turns those details into a general rule: when a single customer supplies more than 30% of revenue and that customer's contract is due for renewal soon, the deal is an automatic HOLD until the renewal clears. The multiple, meaning the valuation ratio at which the deal is priced, does not change that result.